**My sync job treats every Claude Tag "rotated" credential event as an ID change and looks up the Bundle from it. Safe?**

No, both assumptions fail for one credential type. When a sign-in or an automatic renewal replaces the secret of an `oauth2_authorization_code` credential, the Activity Feed records `ccr_agent_proxy_credential_rotated`, but the credential keeps its `id` and the event carries no Bundle ID. Your lookup on `profile_id`, where Bundle IDs normally appear, has nothing to work with.

The same event type does mean a new `id` when a person entered the secret in claude.ai. Compare `previous_credential_id` (the ID before the change) with `credential_id` (the ID after it) before remapping anything. The Claude Tag API is in beta and limited to Claude Enterprise organizations.